An agent that works through many tool-use iterations can consume a large total number of tokens, even while each prompt stays inside the context window. To cap that total in the Claude Messages API, count how often the conversation gets summarized, treat the count as an estimate of cumulative usage, and wind the task down gracefully once the budget is reached. The pieces are a counter in your application and the beta threshold compaction edit `compact_20260112` (header `compact-2026-01-12`), configured with a `trigger` that sets the token threshold and with `pause_after_compaction: true`.